One stoppage can appear twice in a plant's data: as a downtime row from the MES (manufacturing execution system) and as a breakdown-diagnosis record. The morning-plant-pulse skill of Anthropic's Claude for Manufacturing plugin pairs the two on asset and start time so that it is counted a single time. Safety status decides placement. Records in `blocked_safety_unknown` enter no figure and no ranking and are shown as the first list, while those in `safety_flagged` go at the head of the page. All of these groups, including `matched_to_mes_row`, live under `diagnoses` in `pulse_model.json`.